**Tests pass, but does the screen work?**

A theatre company has Claude rebuilding its volunteer sign-up form in a run lasting many hours. The unit tests say nothing about whether the date picker opens or the submit button is visible, and the one developer cannot sit beside the agent to look.

As autonomous tasks grow longer, Claude needs to verify correctness without continuous human feedback, so the agent should be given verification tools. For UI work, three options on or alongside Claude Platform are helpful: the computer use tool, the browser use tool, or a browser automation MCP server.

The developer provides one of them and says in the prompt how to use it:

```text
After each change to the sign-up form, check the form in the browser
before moving on.
```

Claude can then check the form itself during the run.